Bram writes release notes with Claude Code and pastes whole answers into his team's wiki. Each time he runs `/copy`, a picker appears and he chooses the entire reply. He also highlights text with the mouse while reading, which keeps replacing what he had on his clipboard.

Two Claude Code settings handle these annoyances. `copyFullResponse` makes `/copy` copy the full response without showing the picker. `copyOnSelect` is the key for turning off automatic copying of text selected with the mouse, a behavior that applies in fullscreen rendering and in agent view.

Both belong to the short group of keys that Claude Code keeps in the global config, `~/.claude.json`. They do not go in `~/.claude/settings.json`, `.claude/settings.json`, `.claude/settings.local.json`, or managed settings, so Bram makes both changes in `~/.claude.json`.